**Q: In VS Code I saved a diff that Claude Code proposed and the edit wasn't accepted. Saving means accept, doesn't it?**

Only after you have interacted with the proposal. Claude Code 2.1.331 (November 23, 2026) changed VS Code so that saving a proposed diff accepts it only once you have clicked or typed in its proposed side, which is the right one. A notification tells you when a save is refused, or when closing with Save applies nothing.

That release also changed diffs coming from a terminal session. They open without moving keyboard focus, and they open beside a file that has unsaved changes. To answer one of those, click Accept or respond in the terminal.